**A teammate says our company already has self-hosted Claude Managed Agents, but I see no download for the release archive. Is there a signup form I missed?**

Access goes by organization. If you belong to a Claude Console organization that has been granted self-hosted Claude Managed Agents, sign in to the Claude Console at https://platform.claude.com, switch to that organization, and reload the Kubernetes deployment page.

When no organization of yours has access yet, the request goes to your Anthropic account team. They handle both access to self-hosted Claude Managed Agents and access to the release archive download. That archive holds the two Helm charts, `cma-server` and `cma-sandboxes`, that a Kubernetes install uses.